**Reviewing accounts before renewal with a workshop agent**

Reviewing an account ahead of its renewal and detecting churn risk are the jobs of one agent that participants can assemble in Anthropic's Agent SDK workshop. Anyone in sales ops, revenue or account management is the natural audience for this exercise. It is the `account-intelligence/` breakout, one of the use cases in the `02-breakouts` directory of the `anthropics/agent-sdk-workshop` repository.